**Per-customer server addresses rule out file transfers in Claude**

If every customer types in their own address for a remote MCP server, Claude will neither send files to that connector's tools nor take files from them. A **URL pattern** on the Connectors Directory listing is one example of such a setup. To qualify for file transfers, which rely on an experimental MCP extension, the listing needs either a single URL shared by all users or a fixed set of addresses entered under **Multiple URLs**.